A reviewer on the cloud team of an event-ticketing company gets a request to add `"aws:PrincipalAccount": "804820989669"` to a deny statement. He asks the developer how much that line opens up and whether something tighter would do.

The line supports customer-owned storage in Enterprise Frontier Safeguards (EFS), a Claude Platform beta, where Anthropic must get past a resource control policy (RCP) that denies AWS STS actions to outside principals. Its reach is wide: every principal in Anthropic's AWS account becomes exempt, for all the actions and resources that the statement covers.

A narrower exception should be sufficient. However, Anthropic has seen the Claude Console's **Test setup** pass only with the account-wide form. If the reviewer chooses a tighter version, the developer can check it with **Test setup**, which shows several failed checks when a policy blocks Anthropic.